A freelance editor named Colm messages Claude in two places in his client's Slack: the editorial channel and a direct message. He can never tell whether a request registered, and he thinks something is broken because a button he saw in the channel is missing from the DM.

Nothing is broken. Claude Tag, which is Claude working inside Slack, shows a working indicator at the bottom of the thread once a message sends, and that indicator means Claude picked the message up. Its appearance depends on the place. In a channel thread, the indicator carries a **Stop** button. In a DM, it reads "is thinking…", and a DM has no **Stop** button.

Colm only needs to look at the bottom of the thread after sending. If he wants the option to halt Claude partway through a reply, he should ask in a channel thread.